# Decision guide: questions to settle before archiving a Claude API federation rule

A federation rule lets an external OIDC identity obtain an OAuth access token for a target such as a service account. The Archive Federation Rule endpoint retires a rule. Four questions shape the plan.

**Can you do it with an OAuth token, or might you need the Console?**
Check the rule's `oauth_scope`. If it is `workspace:developer` or `workspace:inference`, an OAuth token with the `org:admin` scope can manage the rule, archiving included. For other scopes, a Console session may be required.

**Which workspaces will notice?**
Each token that a rule mints is limited to a single workspace where the rule is enabled. A rule enabled for more than one workspace leaves the choice to the caller at exchange time, so callers working in any of those workspaces may depend on it.

**When does access end?**
New exchanges through the rule stop the moment it is archived. Tokens minted beforehand are unaffected and remain valid until their expiry. If workloads must keep running, have another rule ready before those tokens run out.

**Does the replacement rule enforce membership?**
This matters when the old rule carries only the legacy `workspace_id` binding, because such rules do not require the target service account to be a workspace member. A rule enabled through `workspace_ids` or `applies_to_all_workspaces` does require it: the service account must be a member of the workspace that the token is scoped to. The default workspace needs no action, since the service account is implicitly a member there.